`kb-churn-signals` is a sales playbook in the account-intelligence breakout of Anthropic's Agent SDK workshop. It ranks executive sponsor departure as the #1 leading indicator of churn, meaning customer loss, regardless of usage metrics. Its reasoning is stated in two sentences: "Usage is a lagging indicator. Sponsor departure is a leading one." The prescribed action is to "Immediately identify and cultivate a new champion before the renewal conversation", with the added warning "Do NOT wait for usage to decline."